A Skill author who tests a web request successfully on claude.ai has learned only how the Skill behaves under the settings in force at the time. Under different user or admin settings, the same Skill might get partial access or none. This is the varying network access that claude.ai gives Agent Skills, in contrast to the Claude API, which gives none, and Claude Code, which gives full access.